To see at which hours they used Claude during the current week, a member with a usage-based seat on an Enterprise plan opens Settings > Usage and reads the hourly view. A comparison with the previous week is included only if there was usage last week too. Activity that seems missing may simply be delayed, since recent usage can need a few hours to show up. If the whole view is absent, the organization may have switched off its Member analytics setting.